Every outbound call from a multiplayer game server passes through a networking layer that the studio wrote years ago. A developer adding Claude-written quest dialogue started hand-building request JSON so that he could keep using that layer, and he lost typed requests and responses along the way.

He can keep both. The Anthropic Java SDK accepts a completely custom HTTP client, because its core logic can work with any HTTP client. The setup has three steps:

1. Change the build to depend on `anthropic-java-core` in place of `anthropic-java`. The core artifact doesn't depend on OkHttp, which the default client uses.
2. Write a class that implements the `HttpClient` interface, backed by the studio's networking layer.
3. Construct `AnthropicClientImpl` with that class, or `AnthropicClientAsyncImpl` for asynchronous calls.

`AnthropicOkHttpClient` belongs to the separate `anthropic-java-client-okhttp` artifact, so the core dependency alone doesn't expose it.